**Decision guide: viewing, copying, or downloading your Claude memory**

Claude memory can be exported for backup or for migration to another AI provider. The routes below use the Settings paths of Claude's new memory experience.

**You only want to read what is saved.** Go to Settings > Your Claude and select "Open" next to Claude's memory, or go to Settings > Memory in the older Settings layout. Claude Duet's working notes are not part of this view. Removing those notes is done by deleting your Claude Duet data.

**You want text to paste elsewhere.** Ask Claude in a chat:

```
Write out your memories of me verbatim, exactly as they appear in your memory.
```

Copy the reply and paste it into a local file on your computer. That file can serve as a backup or be brought to another AI service.

**You want files.** On the web or Claude Desktop, go to Settings > Your Claude and select "Export" next to Export memory. The download is a .zip of Markdown files.

The file route has conditions attached. It doesn't appear when memory is off or when data export is blocked. On Team and Enterprise plans, users see it only if "Allow members to export their own data" is on for their organization, and owners don't see it.